Kwame's base image points all of its tools at the company proxy through `ALL_PROXY`. When he adds a flag to supply the proxy's rotating token, the process that runs his team's coding sessions won't start.

He's using the Claude Code self-hosted runner, part of self-hosted environments (public beta on Team and Enterprise plans). The proxy-authorization flags, `--proxy-authorization-command` and `--proxy-authorization-file` (Claude Code v2.1.238 or later), tell the runner where to read a `Proxy-Authorization` header value. With either one set, the runner refuses to start unless `HTTPS_PROXY` or `HTTP_PROXY` holds an `http://` or `https://` URL. It doesn't consult `ALL_PROXY`, so Kwame's setup counts as having no proxy URL.

He sets `HTTPS_PROXY` to the proxy's URL, including the scheme. Case isn't a concern, because the runner reads both variables in upper or lower case.